Suppose a team is halfway through a Slack thread with Claude when an admin adds a Datadog API key in Claude Tag. Claude can use it in that same thread, since key- or token-based credentials work even in threads opened earlier. Any thread started afterward gets newly added tool access automatically, with no extra step. What the admin added is a connector, Claude's own credential for a tool, and this reach into existing threads is not shared by plugins, which apply only to fresh threads.